Enterprise Frontier Safeguards (EFS, in beta) has a cleanup step for a customer-owned bucket that your Claude workspaces no longer use. After you stop using the bucket, delete its storage destination if you can. If you can't delete it, talk to your Anthropic account team before you remove Anthropic's access to the bucket. That caution still applies once everything in the bucket is past the retention period.